A developer running a property-management service has Claude read tenants' repair emails. Her prompt pleads for "only JSON, with exactly these fields," and a pile of string-cleanup code tries to reshape each reply before it reaches the work-order database.

Structured outputs on Claude Platform replace that workaround. She sends a JSON schema along with the request, and Claude's response follows it. The schema describes the fields and their types, so the required shape is stated in the request itself. With a model such as `claude-opus-5-6`, she adds this to the Messages API request body:

```json
"output_config": {
  "format": {
    "type": "json_schema",
    "schema": {
      "type": "object",
      "properties": {
        "unit": {"type": "string"},
        "urgent": {"type": "boolean"}
      },
      "required": ["unit", "urgent"],
      "additionalProperties": false
    }
  }
}
```

The JSON comes back in the response's text content block, ready for her code to parse.